An operations team has a Go chat bot that lets Claude restart servers. Restarts should happen only after the on-call engineer says yes, and the developer is unsure where that question goes when the SDK is looping through tool calls automatically.

With the Anthropic Go SDK's beta tool runner (`BetaToolRunner`, package `toolrunner`), the place is the tool's handler, the function that executes when Claude calls the tool. The outer loop cannot deny a call, since the runner always runs tools. An approval gate, meaning a check that comes before the work, can:

```go
func(ctx context.Context, input RestartInput) (anthropic.BetaToolResultBlockParamContentUnion, error) {
    if !approved(input.Host) {
        return anthropic.BetaToolResultBlockParamContentUnion{}, fmt.Errorf("denied by the user: %s", input.Host)
    }
    // restart the host here and return the result
}
```

`RestartInput` and `approved` are the team's own code. Handlers for one turn run concurrently, so `approved` has to be safe for parallel calls.